Film festival staff use an assistant on Claude Haiku 5.5 with two custom tools. One looks up a film's running time in about a second. The other rebuilds the ten-day screening schedule on a separate system and takes minutes. The developer wonders whether both should answer "working on it" and report back.

Only the schedule rebuild should. Async tools on the Claude Messages API are meant for custom tools that take minutes, such as test runs, builds, or jobs on another system. For the rebuild, the app sends a `tool_result` with `status: "running"` immediately and another `tool_result` with the schedule later, so the conversation continues in between.

The running-time lookup is better served by one ordinary result. Sending a result later usually costs an additional request and a response, and for a tool that returns in seconds the ordinary result is simpler.